A build engineer leaves Claude Code working through a long dependency upgrade while he is at lunch. He returns to a turn that ended with `API Error: No response from API`, and he considers writing a script that resends the prompt whenever this happens.

Claude Code has an environment variable for this: `CLAUDE_CODE_RETRY_WATCHDOG`. Normally, when a streaming request gets no response headers in time and its retry misses the deadline too, the turn ends with that error. With the variable set, Claude Code keeps retrying under its retry budget instead of ending the turn.

It does not retry everything. Outside fast mode, it stops on responses such as a `429` for a usage-credit spend limit (v2.1.239 or later), or a `429` or `529` carrying `x-should-retry: false` (v2.1.311 or later; it still retries when the API couldn't check usage credits).